Some edits made while tuning a Claude-powered app against an eval are repairs rather than preferences. If a request includes a parameter that the target model answers with an error, correcting it mends a defect. A reviewer reading the list of changes now applied to the codebase needs to see which entries are of this kind, and the closing report of a `/claude-api hillclimb` run shows it by tagging each such fix `[REQUIRED]`.